During a cleanup, Lena moves `experiments/ranker.py` into `src/`. Instead of the usual result, her pull request gets a comment from Claude saying that Approvals did not run, and she can't merge.

Her repository enforces a Claude Approvals policy whose rules cover `src/**` but say nothing about `experiments/`. A path is covered when an enforced rule with a `verdict` matches it. When a file moves between a path that rules cover and one that they don't, Claude posts that comment. If GitHub requires the **Claude Approvals** check, merging then takes permission to bypass that requirement.

Lena can ask someone who holds that permission to merge. To stop it from recurring, the policy's owner covers every path with root rules that omit the `if` key, for example one rule with `paths: ["**"]`. Approvals reads policy files from the default branch, so that rule has to merge there first.